**Q: I edited `.claude/settings.json`, so it no longer matches the Claude Code Migration Kit's template. Claude will halt on any difference from the template, won't it?**

A: Not under `prompts/04-translation-kickoff.md`. If the file exists and carries deny rules for this migration's expensive commands, Claude is told to proceed silently. The prompt expects the template to have been adapted per `templates/settings.README.md`, and it counts any dissolve edit that you made at a gate as part of that adaptation. (The prompt uses "dissolved" for the case where Step 4 folds into the translation loop.)

With an existing file, Claude halts and asks in only two cases: the file lacks deny rules entirely, or Claude can't tell whether you sanctioned its contents. It is told never to install or overwrite the file.